A greeting card generator uses two old tricks. It turns up the randomness setting for livelier verses, and it writes the opening words of the model's reply itself ("Dear friend,") so that the model continues from there. Moving the code to Claude Opus 5.6 produces 400 errors.

Both tricks break request rules for `claude-opus-5-6` on the Messages API. First, requests must omit the sampling parameters `temperature`, `top_p`, and `top_k`. Second, `messages` (`Messages` in C# and Go) must not end with a prefilled assistant turn, known as prefill. Breaking either rule can return a 400 error.

This Python request has no sampling parameters and ends on a user turn:

```python
client = anthropic.Anthropic()

response = client.messages.create(
    model="claude-opus-5-6",
    max_tokens=4096,
    messages=[
        {
            "role": "user",
            "content": "Write a playful birthday verse that begins with 'Dear friend,'",
        }
    ],
)
```